**The organization endpoint in Anthropic.GoogleCloud**

The organization endpoint was added to Anthropic.GoogleCloud, the Google Cloud package of the Anthropic C# SDK, in version 0.3.0 on 2026-10-20. It shipped as part of a single `google-cloud` feature entry that covered two changes: the new organization endpoint and the package's switch to the v1 endpoints. The previous release, 0.2.0 from 2026-10-14, predates the addition.